To read the messages of an agent working inside a workflow run (an agent-written program the server executes) in Claude Managed Agents (beta), open that thread's own stream, since message events remain there. Watching threads appear and change status needs no extra stream. Creation is reported by `session.thread_created`, and status by `session.thread_status_running`, `session.thread_status_idle`, and `session.thread_status_terminated`, all of which also reach the session's primary stream. If you use webhooks, the server treats these threads like other child threads and sends their thread webhooks.